**Two identifiers, two calls: how a user profile connects a customer to a request**

End-customer attribution on the Claude API involves two identifiers that are easy to confuse. One is a `reference_id`, which you supply when you register a customer. The other is the user profile ID, a `uprof_` value that the API returns. Only the second one goes on Messages requests.

Registration in the Python SDK is `client.user_profiles.create`, and three of its arguments describe the customer. `name` is a label such as the company's name. `access_type` states the relationship: `"passthrough"` fits a customer that buys API access from you, and the argument is left out for a customer that uses your product, where the default is `application`. `external_user_details` is a dictionary, and `reference_id` goes inside it.

```python
profile = client.user_profiles.create(
    name="Example Corp",
    access_type="passthrough",
    external_user_details={"reference_id": "cust-123"},
)
message = client.messages.create(
    model="claude-opus-5-6",
    max_tokens=16000,
    messages=[{"role": "user", "content": "Hello"}],
    user_profile_id=profile.id,
)
```

Here `client` uses a Developer API key, not an Admin API key. The value `"cust-123"` appears only in the first call. The request to `claude-opus-5-6` is attributed through `user_profile_id`, which receives `profile.id`. Because the create call isn't idempotent, production code registers a customer once, stores the ID and reads it back for later requests.

Mixing up the two values matters most on Amazon Bedrock and Vertex AI. On those platforms a successful response is no proof that the ID it carried belongs to a real profile, so success alone can't show that the code sent `profile.id` and not some other string. Bedrock adds a second condition: the ID travels as a top-level `user_profile_id` body field, only certain models and endpoints take it, and elsewhere it can return a 400.